Not every Covered Model (a model requiring 30-day data retention unless you qualify for zero data retention) follows the same steps on Claude Models on Google Cloud (Google managed). Claude Opus 5.6 needs data sharing, which gives Anthropic access to its prompts and responses. For the others, you follow the enablement steps on the model's page. Rules for handling data on this offering come from Google Cloud and are described in "Agent Platform and zero data retention". The model pages themselves open from Google Cloud's "Anthropic's Claude on Google Cloud models".